# Moving a single-host stack from the old folder to the new

A secondhand bookshop catalogs donations with self-hosted Claude Managed Agents on Docker Compose. The sandboxes are stopped, the backup is clean, and the new release sits extracted in its own folder. The owner's nephew needs the exact switch-over.

It takes two commands, where `<new-directory>` is the full path of the new archive's `compose` directory. From the old Compose directory, confirm that the new `.env` exists and stop the old stack:

```bash
ls "<new-directory>/.env" && docker compose down
```

Never add `-v` to `docker compose down`, because that option deletes the database.

Next, build and start the new stack:

```bash
cd "<new-directory>" && docker compose up --build -d
```

This command waits until the server is healthy. The new release migrates the database before its server starts.